Before a recipe app's launch, a developer load-tests its meal-planning agent with 100 simulated users against a server that uses the in-memory store. The count of sessions working at the same moment never climbs past 64.

That plateau is `limits.max_active_sessions`, a setting of self-hosted Claude Managed Agents that caps how many sessions run a turn at once. The default is `64`, a value of `0` removes the limit, and the environment variable is `CMA_LIMITS__MAX_ACTIVE_SESSIONS`. To test 100 concurrent users, the developer sets it to `100` or more in the YAML settings file and restarts.

The setting applies only with `store.backend: memory`. If the production deployment uses `store.backend: postgres`, the value to tune is `scheduler.max_concurrent_turns`, which limits the turns that each server runs at once and defaults to `128`.